**The secret is missing when I fetch my endpoint**

A developer who reads back an existing Claude API organization webhook endpoint (a beta feature) finds its ID, URL and event types, but no secret for checking signatures. That is expected. Anthropic reveals the value only when the endpoint is created or when the secret is replaced, and it should be stored securely at that moment. The value carries the prefix `whsec_` and comes in the `signing_secret` field.